`container["skills"]` in a Claude Messages API request holds one entry per Agent Skill, and a pinned custom entry has three keys: `type`, `skill_id` and `version`. Take the version ID from the create-version response or from the List Skill Versions API. It is always a string, so keep it quoted in JSON or YAML even when it looks numeric. In Python:

```python
container = {
    "skills": [
        {
            "type": "custom",
            "skill_id": "skill_01AbCdEfGhIjKlMnOpQrStUv",
            "version": "skver_01AbCdEfGhIjKlMnOpQrStUv",
        }
    ]
}
```